**I've always assumed that anyone who handles billing in our Claude Enterprise org has to be made an Owner. Is there a smaller grant?**

There is. Custom roles on Enterprise plans can carry admin permissions, which hand over access to particular admin settings, such as billing, user management or privacy, without giving the person the Owner role. A "Finance" role with Billing access would cover your case. You set this on the role's Permissions tab under Organization settings > Roles.

Configuring admin permissions is optional. A role where you leave them unconfigured grants no admin access at all, and administration remains with your Owners and Primary Owners.